**The `thinking` parameter on Claude Opus 5.6, Sonnet 5.6 and Opus 5.5**

The `thinking` parameter of the Claude Messages API cannot switch thinking off on Claude Opus 5.6, Claude Sonnet 5.6 or Claude Opus 5.5, because thinking is always on for these three models. Leaving the parameter out has the same effect as sending `{"type": "adaptive"}`. Sending `{"type": "disabled"}` returns a 400 at every effort level (the `output_config.effort` setting), and a request that carries a thinking budget also returns a 400.